**Troubleshooting: Claude Code quits with an "unrecoverable interface error"**

*Symptom.* Claude Code closes and leaves a line like this in your terminal:

```text
Claude Code exited after an unrecoverable interface error (<error>).
```

*Cause.* The terminal interface, the part of Claude Code that draws the session on screen, hit an error it couldn't recover from, so the program exited. Claude Code has two renderers for that interface, classic and fullscreen, and the failure can occur in either one. The underlying error appears in the parentheses.

*Longer variant.* A second sentence is added only when the failure came while the fullscreen renderer was starting up:

```text
Claude Code exited after an unrecoverable interface error (<error>). It happened while the fullscreen renderer was starting, so the next launch will use the classic renderer (CLAUDE_CODE_DISABLE_ALTERNATE_SCREEN=1 forces that any time).
```

That sentence names the environment variable setting `CLAUDE_CODE_DISABLE_ALTERNATE_SCREEN=1` as the way to force the classic renderer whenever you want it. Although the message predicts a classic launch, what the next launch really does depends on how you turned fullscreen on.

*Recovery.*

1. Start Claude Code again.
2. To continue the conversation you were having, run the resume command from the same directory as before:

```bash
claude --resume
```

*Version check.* Releases before v2.1.236 printed nothing after this kind of failure, and Claude Code simply exited. On one of those versions, the absence of a message doesn't rule out an unrecoverable interface error.